**Upgrading Rivet in a Zoom integration: scope and risks**

The Zoom plugin is a partner-built Claude plugin for planning, building and debugging Zoom integrations, and it lives in the GitHub repository anthropics/knowledge-work-plugins. One of its skills, rivet-sdk, carries a reference file titled "Rivet Versioning and Compatibility". The file deals with upgrades of the `@zoom/rivet` package, and it directs developers to the plugin's standard SDK upgrade workflow in `general/references/sdk-upgrade-workflow.md`.

On top of that standard workflow, the rivet-sdk skill frames a Rivet upgrade as three checks run in parallel. The first looks at release changes in the `@zoom/rivet` package itself. The second looks at changes in the underlying Zoom API and in event payloads. The third looks at changes to the Marketplace app's config and scopes. A package version bump is therefore only one of three things under review.

The versioning reference names four compatibility risks. Module and auth behavior can drift from one version to another. Type aliases or the signatures of endpoint wrappers can change. The shape of event payloads can differ for webhook types. Finally, receiver behavior can change in Node runtime or Lambda environments. The four risks cover different parts of an application: its authentication, its typed calls to endpoints, its handling of incoming webhook data, and the environment in which its receiver runs.